Oskar has a new laptop, admin access to his startup's github.com repository, and a plan to let teammates ask Claude for fixes in issue comments. He uses Claude Code daily and wants to know what to type first.

Quick setup of the Claude Code GitHub Action begins with the GitHub CLI. Oskar installs it from cli.github.com and, since he isn't signed in yet, signs in from his shell. He then starts Claude Code in the repository he wants to connect:

```bash
gh auth login
claude
```

At the Claude Code prompt, rather than in the shell, he runs:

```text
/install-github-app
```

Setup may report that the GitHub CLI is missing permissions. In that case it prints a command, and Oskar runs that command and starts the setup again.